A build engineer keeps one codebase for a Zoom bot but compiles it against several releases of the Linux library. The field that carries the join token is named differently from one release to another, and she doesn't want a separate branch for each.

The Meeting SDK Linux guide in the partner-built Zoom plugin, in Anthropic's knowledge-work-plugins repository, settles this at compile time. The developer defines a macro that reflects which field exists, and the preprocessor picks the matching assignment:

```cpp
// Define a macro to check field existence at compile time
#ifdef HAS_APP_PRIVILEGE_TOKEN
    params.app_privilege_token = token;
#elif defined(HAS_ON_BEHALF_TOKEN)
    params.onBehalfToken = token;
#else
    params.userZAK = token;
#endif
```

With `HAS_APP_PRIVILEGE_TOKEN` defined, the token goes into `app_privilege_token`. Otherwise, `HAS_ON_BEHALF_TOKEN` selects `onBehalfToken`. When neither macro is defined, the code sets `userZAK`. Here `params` is the join structure `join_param.param.withoutloginuserJoin`.